**Q: I'm maintaining an MCP client. If a server's sampling request asks me to attach context, must I comply or send back some kind of refusal?**

You have no obligation to do either. In Model Context Protocol (MCP) Sampling, the `includeContext` field is the server's request that the client attach context information to the prompt. The client MAY modify or ignore it without communicating that to the server. For example, your client could determine that honoring the field in a particular request would require sharing sensitive information with the server, and constrain its response accordingly.

The `"thisServer"` and `"allServers"` values of this field are deprecated in protocol version `2026-07-28`, as is the Sampling feature as a whole.